The Activity Feed activity named `org_compliance_api_settings_updated` is recorded whenever the Compliance API is turned off, or turned back on, in Claude Console. It gives the audit trail two details: who changed the setting and when. The entry for a disable is written even though other activity isn't recorded while the Compliance API is off.